**My Python code has always grabbed the first content block of Claude's reply as the answer. Is that still safe with thinking?**

No. With thinking, the reasoning Claude does before replying, a Messages API response can begin with a `thinking` block, so the first item in `response.content` isn't always the answer. It isn't always a thinking block either, because Claude may not think at all about a simple question, so a fixed position is unreliable in both directions.

Check each block's type and pick out the `text` ones. With the Anthropic Python SDK, where `response` is the result of `client.messages.create`:

```python
for block in response.content:
    if block.type == "text":
        print(block.text)
```

This prints the answer whether or not thinking blocks come before it.